**Does `recommended_model` on a refused response mean that model turned me down as well?**

*That's how I've been reading it, so I drop those requests.*

No, and you may be discarding requests that could still be answered. With server-side fallback on the Claude API (beta, `server-side-fallback-2026-07-01`), a response that is still a refusal while `recommended_model` names a model means the named model was rate limited or overloaded. The problem was capacity.

There are two fixes. Send the request directly to the model in `recommended_model`, or raise your rate limits for that model.

The case you had in mind looks different: a fallback model that ran and declined leaves a `fallback_message` entry. Read `stop_details` and `usage.iterations` to tell the two apart.